# Code review: moving a form-filling desktop bot to Claude Haiku 5.5

The pull request swaps the model of a Python computer use bot on the Claude API from Claude Haiku 4.5 to Claude Haiku 5.5, launched October 7, 2026. Its settings file now reads:

```python
MODEL = "claude-haiku-5-5"
COMPUTER_TOOL = "computer_20250124"
SAMPLING = {"temperature": 0.2, "top_p": 0.9}
PREFILL = "Next action:"  # sent as an assistant message
```

**`COMPUTER_TOOL` (blocking).** Claude Haiku 5.5 answers `computer_20250124` with a 400 error. This bot calls the Claude API, so it needs the `computer_toolset_20260801` toolset, which is also the choice on Google Cloud. A port to Amazon Bedrock would use `computer_20251124`.

**`SAMPLING` (blocking).** On Claude Haiku 5.5, `temperature` and `top_p` can each return a 400 error, as can `top_k`. Please remove them.

**`PREFILL` (blocking).** Assistant message prefill can return a 400 error on this model as well. Search the project for `budget_tokens` too, since manual extended thinking carries the same risk.

**Conversation history (verify).** If the bot rewrites `system`, `tools`, or earlier turns between steps and then sends thinking blocks back, Claude Haiku 5.5 can reject the request with a 400 error.

**Hand-written tool loop (suggestion).** Python SDK 1.12.0 and TypeScript SDK 0.132.0, from October 7, 2026, added beta classes for the computer use tool and the browser use tool. We would subclass the computer use class and write one method per tool against our desktop automation. The SDK would then run the tool loop and our approval callback. For the browser, it also runs the URL and file policies that the developer sets.